Talking to an agent in Claude Managed Agents means exchanging events. The client sends one, a `user.message` for instance, and reads the events produced in return. This two-way stream of input and output is the conversation. It belongs to a stateful object that references an agent by ID, an environment and initial instructions. That object is the Session, at `/v1/sessions`.